The Omni Analytics plugin for Claude has five app and draft tools in its Claude marketplace tool list: `getApp`, `getAppDraft`, `patchApp`, `putApp` and `publishDraft`. They are part of a total of 24 listed tools. The plugin's description names building new dashboards and custom apps as one of the things users can do with it.